Plans shift, and a new text that raises a party's guest count makes a saved recipe and shopping list out of date. The user can tell Claude about the change and ask for rescaled quantities in both, and Claude adjusts the note it saved earlier. Updates of this kind to Apple Notes go through "Read and Write Apple Notes", an extension of Claude for Desktop on a Mac.